A developer who wants Claude Opus 4.8 from Claude in Amazon Bedrock, the Messages API on the `bedrock-mantle` endpoint, writes the provider's name and a dot ahead of the model name. The resulting string is `anthropic.claude-opus-4-8`. Asking for Claude Fable 5.1 instead gives `anthropic.claude-fable-5-1`. The shared opening, `anthropic.`, is called the provider prefix.

```python
from anthropic import AnthropicBedrockMantle

client = AnthropicBedrockMantle(aws_region="us-east-1")

message = client.messages.create(
    model="anthropic.claude-opus-4-8",
    max_tokens=1024,
    messages=[{"role": "user", "content": "Hello, Claude"}],
)
```